**A sign-in screen says that a collector also gets the token**

Signing in to Claude Code on his first day at an engineering firm, Darius sees the row `Telemetry collector that also gets your token` with a host name beside it, and asks his administrator what it means.

The firm uses in-app Entra ID sign-in, and **Collector authentication** in the Enterprise Admin Console is **Reuse the inference credential**. With that setting and either in-app Workforce Identity or in-app Entra ID sign-in, Claude Code 2.1.345 and later sends the developer's access token to the organization's OpenTelemetry collector. The row shows that collector's host.

The token isn't limited to Claude. A Microsoft token gives access to the Azure AI services that the developer can reach, and a Google Cloud token from Workforce Identity gives access to everything the developer can reach in Google Cloud. Administrators should choose this option only for a collector that they operate.